At a veterinary clinic group, office manager Yuki wants Claude available inside her Google spreadsheets today. The company's administrator, Ben, would like to roll it out to the front-desk staff before everyone else.

Both are setting up the Claude for Google Workspace add-on, in beta on all paid Claude plans as of October 6, 2026. Yuki's path has two steps: install the add-on from the Google Workspace Marketplace, then open a file and go to Extensions > Claude > Open Claude. Claude appears in a sidebar next to the file. Ben works from the Google Admin console, where admins can deploy the add-on to their domain or to selected groups, so he can choose the front-desk group first. Anthropic's Help Center guide covers setup.